**Q: I've been running `claude -p` jobs all week on my Max account. My plan usage keeps climbing and the API credit balance hasn't moved. Bug?**

Most likely not a bug: that pattern is what you get when you're signed in with your Claude plan. In that mode, both `claude -p` and Claude Agent SDK usage come out of your plan's usage limits, and your monthly API credits aren't touched.

To spend the credits that Max, Ultra, and Team plans include, run `claude -p` or the Agent SDK yourself with an API key from the Claude Console organization you linked when claiming. Usage is then billed as Agent SDK usage. Runs started by the Claude Code GitHub Action, an IDE extension, or the Claude desktop app remain uncovered.